**We run the computer use and memory tools in our own code, and we also use some MCP connector tools. Which of these can I answer with a "running" result and finish later?**

None of them. On the Claude API, a call can be async (answered first with `status: "running"`, with the output sent later) only when its tool is a custom tool that the request defines. Running a tool in your own code isn't sufficient: Anthropic-schema client tools, such as bash, text editor, memory and computer use, are excluded. Calls to server tools and to tools of the MCP connector are excluded as well, and so are calls to the wait tool itself. A tool you define with your own `name`, `description` and `input_schema`, such as a `run_tests` tool, is the kind that qualifies.